**Porting question:** My agent, environment and vault already exist in Claude Managed Agents. What does the Python call look like that ties them together with a GitHub repo on `main`?

**Answer:** One `client.beta.sessions.create` call in the Python SDK does it:

```python
import os

session = client.beta.sessions.create(
    agent=agent.id,
    environment_id=env_id,
    vault_ids=[vault_id],
    resources=[{
        "type": "github_repository",
        "url": "https://github.com/owner/repo",
        "authorization_token": os.environ["GITHUB_TOKEN"],
        "checkout": {"type": "branch", "name": "main"},
    }],
)
```

The `resources` entry clones the repository into the session container before the agent starts, and `checkout` selects the branch. The vault in `vault_ids` holds the OAuth credential for the GitHub MCP server, while `authorization_token` is a separate token for git access. Repositories stay attached for the session's lifetime, so mounting a different one requires a new session.